Connections and flows in Subtotal each have several tools named after them in Claude: `get_connection`, `get_connection_activity`, `list_connections` and `list_connection_purchases` for the first, and `get_flow`, `list_flow_actions` and `list_flow_activity` for the second. Alongside these are `ask`, `get_account`, `get_data_model`, `get_metric`, `get_product`, `get_purchase`, `get_retailers` and `get_usage`. All of them appear in the tool list of Subtotal: For Brands, a plugin in the Claude marketplace.